# A mentoring conversation about hosting Claude's scripts

**Junior engineer:** I want Claude to call our tools from code. Is Anthropic's programmatic tool calling the only way?

**Senior engineer:** No. It's a pattern with three implementations: client-side direct execution, self-managed sandboxed execution and Anthropic-managed execution. The first two run on our infrastructure.

**Junior:** Which should I look at first?

**Senior:** Check whether we're on a supported platform and model, such as Claude Sonnet 5.6 on the Claude API or Claude Platform on AWS. It isn't available in Managed Agents, and Claude Haiku 4.5 doesn't support it. If we qualify and don't need to run our own execution environment, the managed version fits.

**Junior:** What do we operate in that case?

**Senior:** No infrastructure. A tool definition turns it on, with the code execution tool at `code_execution_20260120` or later. Anthropic looks after the containers, runs the code and secures tool call communication. The Python environment is opinionated and tuned for Claude, and it's safe and secure by default.

**Junior:** And if the managed offering doesn't fit?

**Senior:** Then security decides. When it's critical, we build our own sandbox. We'd have safe execution and full control of the environment, but it's complex to build and maintain, and we'd manage inter-process communication along with the infrastructure.

**Junior:** Running the code straight in our app sounds easier.

**Senior:** It's the smallest implementation, but the code is untrusted and unsandboxed. Pick it only if the application can safely run arbitrary code, a minimal build is what we want, and the managed offering doesn't suit our needs.